**Building a first bug-fixing agent with the Claude Agent SDK**

A developer who wants a first hands-on project with Claude Code as a library can start with an agent that locates bugs in existing code and repairs them. That project is the one built in the Claude Agent SDK Quickstart, which also handles SDK installation and API key setup. The same guide describes the API key authentication methods to use: unless previously approved, Anthropic does not let third-party developers offer claude.ai login or rate limits in their products, including agents built on the Agent SDK.